**Q: I'm new to the Claude computer use tool and made my screenshots really small. Clicks are inaccurate all over, with no pattern I can see. Where do I start?**

Raise the resolution. When click accuracy is poor across the board with the computer use tool, the likely culprit is a resolution that's too low. Try 1280x720 as your baseline and check whether accuracy recovers.

That size is also one of the two suggested for general desktop tasks, alongside 1024x768. Going far in the other direction has a cost too: resolutions above 1920x1080 are best avoided for performance reasons. If your screenshots differ in size from the real display, scale the coordinates Claude returns before you click.